# Troubleshooting: plugins are using context in Claude Code sessions where you never call them

**Symptom.** You installed a few Claude Code plugins (directories of skills, agents, hooks, or MCP servers loaded as one unit). Now tokens go toward them and the context window has less room, although nothing from those plugins ran in the session.

**Cause.** This is expected behavior. Being enabled makes a plugin part of every session, whether or not you use it there. Claude has to know what is available, so on every turn its context includes the name and description of each skill, agent, and command that it can invoke on its own. Those tokens count toward your usage.

**What is not the cause.** The complete text of a plugin's skills and agents is not loaded up front. That text enters context only when the skill or agent is used. MCP servers have their own rule: what a plugin's MCP servers add per turn follows MCP tool search.

**Find candidates.** Run `/plugin` and go to the **Installed** tab. Its **Not used recently** group lists the plugins you could turn off.

**Fix.** Disable the plugins you don't need. Disabling stops a plugin and leaves it installed. You can do it with `/plugin` inside a session, or from your shell with this command:

```
claude plugin disable
```

**Prevention.** Before the next install, open the plugin from the **Marketplaces** tab in `/plugin`. Plugins in Anthropic's official marketplace display a **Context cost** estimate there, so you can weigh the footprint in advance.